At a field station with a patchy internet connection, an ecologist starts a sequencing analysis and it stops early because it could not fetch the packaged software it needs to run.

In nf-core terms this is a failed container pull, and the troubleshooting reference of the nextflow-development skill, in the bio-research plugin of Anthropic's knowledge-work-plugins repository, lists three responses to it. The first is to check network connectivity. The second is to try Singularity in place of Docker by passing `-profile singularity` to the run.

The third applies to offline use, which suits a site like his. The pipeline can be downloaded at a chosen version:

```bash
nf-core download <pipeline> -r <version>
```

He replaces `<pipeline>` with the name of the nf-core pipeline he is running and `<version>` with the version he wants.